**Modifying a saved MCP Inspector server from the command line**

A saved server in the MCP Inspector's catalog may need a new target, different environment values (`-e`), another `--cwd`, `--header` or `--protocol-era`, DPoP switched on with `--dpop`, or a new name. One MCP Inspector CLI method handles all of these changes: `servers/edit`. It writes only the writable catalog, so a `--config` file cannot be edited this way, and an in-memory secret store blocks both `-e` values and renames.

```bash
mcp-inspector --cli --method servers/edit --server my-server --dpop
```